The Code tab's live preview was improved in Claude Desktop v1.18286.0 (2026-07-02). It began reporting honest connection and loading status, including when a page arrived but never finished loading, or when a server overloaded itself with requests. The preview also gained browser-style Back, Forward, and Reload/Stop controls, and it let users close other preview tabs.